The Taokeh connector splits the work between Claude and the server of Taokeh, the accounting software for Malaysian small businesses. Claude is the one that reads the user's documents. According to Taokeh's listing in the Claude marketplace, the Taokeh server never calls a language model on connector requests. Its role is to check the fields Claude sends, recompute the arithmetic and file the draft.